**Passing `type` to `with()` on a Managed Agents class should be harmless in the new Anthropic PHP SDK, since it's the same value anyway. Can I leave it in?**

No, remove it. In the PHP SDK for Claude API version 2026-10-21, `with()` no longer takes `type` on classes whose required type has only one possible value. The property defaults to that value.

```php
// Before
ManagedAgentsTextBlock::with(text: 'Hello Claude!', type: Type::TEXT);

// After
ManagedAgentsTextBlock::with(text: 'Hello Claude!');
```

With named arguments, a leftover `type:` makes PHP throw "Unknown named parameter". Positional calls on these beta classes need a closer look, because every argument that came after `type` moves up by one position.